**We run a marketplace with independent sellers. If we adopt Claude for commerce, who operates it and supports it, us or Anthropic?**

You do. Claude for commerce is an open-source blueprint, meaning a reference implementation that you fork and adapt. It isn't a supported product, and it isn't a hosted service. The blueprint covers two agents built on Claude. One is a shopping agent, which customers use inside your app. The other is a merchant agent for the people running the store. A marketplace fits that second role: the merchant agent is meant either for a business's own operations staff or for the sellers on its platform, so your independent sellers are among its intended users.